**Can GoMarble keep an eye on ad accounts without me asking each time?**

It can, through scheduled agents. The Claude marketplace listing for GoMarble, a paid media plugin for Claude, says users can "set up agents that watch your accounts on a schedule." That means monitoring is set up to recur instead of depending on a new question every time. The ad platforms that GoMarble connects are Meta, Google, TikTok, LinkedIn and Microsoft Ads. As for altering accounts, the listing says changes are proposed first and applied only after the user approves them.